Reviewing a pull request for a bike-rental chatbot, a PHP lead spots two doubtful choices. The code substitutes its own tool answers but adds only those answers to the conversation, and it does so on every turn, even when Claude asked for no tool.

Both need changing for the Claude PHP SDK's tool runner (beta). A `pushMessages()` call makes the runner skip its automatic append for that turn, so the call must supply two messages: Claude's assistant message and the user message holding the tool results. It should also run only when the turn contained tool calls.

```php
if ($toolResults !== []) {
    $runner->pushMessages(
        ['role' => 'assistant', 'content' => $message->content],
        ['role' => 'user', 'content' => $toolResults],
    );
}
```

This belongs inside `foreach ($runner as $message)`, with `$toolResults` built from that message. On a turn without a tool call, state stays untouched so the loop exits.